An engineer is building a live wall display for a support center that should update as soon as Zoom events occur. His service has no address open to the internet, and he would rather not add one.

The `zoom-general` skill in the partner-built Zoom plugin for Claude describes `zoom-websockets` for cases like this. It receives Zoom event notifications over a persistent WebSocket, a connection that stays open, instead of the HTTP POST requests that webhooks send to an endpoint. Latency is lower than with webhooks, and there is no exposed endpoint. The trade-off is a more complex setup. The skill rates `zoom-websockets` best for real-time, security-sensitive use, while webhooks are best for most use cases. The engineer accepts the extra setup to get faster updates without a public endpoint.